To scope a system message to a turn, a Claude request uses the beta `mid-conversation-system-clear-at-2026-08-21`, which turns on `clear_at` system messages. Five platforms carry this beta: Microsoft Foundry, Vertex AI, Amazon Bedrock, Claude Platform on AWS and the first-party Claude API. Callers on Vertex or Bedrock supply the string as a beta value. Its model list is the one for mid-conversation system messages, so Claude Sonnet 5 is excluded while Claude Haiku 5.5, Sonnet 5.5/5.6, Opus 4.8/5/5.5/5.6, Fable 5/5.1/5.2 and Mythos 5/5.1/5.2 qualify.